**Briefing: agent, session, event and thread endpoints under `/anthropic/v1`**

Anthropic's beta API reference lists endpoints for agents and for sessions, and it places events and threads beneath an individual session.

Agents have six endpoints. The collection path creates and lists them, and the `{agent_id}` path reads and updates one:

```
POST /anthropic/v1/agents                      Create Agent
GET  /anthropic/v1/agents                      List Agents
GET  /anthropic/v1/agents/{agent_id}           Get Agent
POST /anthropic/v1/agents/{agent_id}           Update Agent
POST /anthropic/v1/agents/{agent_id}/archive   Archive Agent
GET  /anthropic/v1/agents/{agent_id}/versions  List Agent Versions
```

Sessions follow a similar layout and add a delete operation:

```
POST   /anthropic/v1/sessions                       Create Session
GET    /anthropic/v1/sessions                       List Sessions
GET    /anthropic/v1/sessions/{session_id}          Get Session
POST   /anthropic/v1/sessions/{session_id}          Update Session
DELETE /anthropic/v1/sessions/{session_id}          Delete Session
POST   /anthropic/v1/sessions/{session_id}/archive  Archive Session
```

A session's events can be read in two ways. List Events (`GET /anthropic/v1/sessions/{session_id}/events`) lists them, while Stream Events (`GET /anthropic/v1/sessions/{session_id}/events/stream`) streams them. Both endpoints carry the same warning for client code. When a built-in tool call produces a result, that result can be a `user.tool_result` event or an `agent.tool_result` event, and a client should handle both types.

Threads are also addressed through their session. List Session Threads uses `GET /anthropic/v1/sessions/{session_id}/threads`, and Get Session Thread retrieves one with `GET /anthropic/v1/sessions/{session_id}/threads/{thread_id}`, which needs both the session's identifier and the thread's.